Every state covered by the Medicaid policy crawl in the fraud-detection skill of Anthropic's healthcare plugin gets a config with the same layout: `name`, `kind:"state-policy"`, `state`, `index`, `fetchVia`, `out:"policy/<st>"` and a document list `docs:[{title, detector, url, pp}]`. The template for that layout is `ny.json`. New configs are saved next to it, each named with the state's two-letter code in lowercase, which the skill's `CRAWL.md` writes as `<state>.json`.